mastodon-community-feedback-poll is one of the skills in Mastodon Posts Skills - Automations.app, a Claude marketplace plugin made by Automations.app. As the plugin's listing describes it, the skill prepares neutral drafts of Mastodon polls together with plans for interpreting them. Both the drafts and the plans respect instance limits, single/multiple choice semantics, participant privacy and self-selection bias.